**Scattered context and Claude Tag**

Two engineering leaders quoted in Anthropic's Claude Tag guide for startups, published November 13, 2026, explained the product's value in terms of context. Claude Tag adds Claude to a team's Slack channels and gives it connectors to the team's tools.

Alex Dejeu, engineering manager at the fintech startup Kikoff, described a division of labor. A single person can manage only so much context, Dejeu said, so Claude Tag helps Kikoff organize and own some of it while the team manages the outcomes. Dejeu also said, "I'm always hyped when Claude catches an issue before a monitor or human does."

Mike Chen, head of engineering at NavigateAI, a maker of AI copilots for construction field teams, gave a debugging case that he called the company's biggest "wow!" moment. A load issue seemed to be caused by a customer, since that customer's calls were failing, and Chen said a normal human response would have been to keep chasing the customer. Because Claude had access to so many other data sources, it found the actual cause, an uninstrumented internal cron job running during the same time.

The guide reported that NavigateAI's mean time to resolve issues improved with Claude. In one case the root cause was identified eight minutes after a Sentry alert fired, and the fix merged 93 minutes after that alert. Chen said Claude Tag supplies both speed and structure: "It's a brain that connects the dots across all our tools, so we get the structure without having to build it ourselves."

According to the guide, everyone its authors spoke with across eight startups shared an "aha!" moment, realizing that a minutes-long Claude Tag conversation had replaced days of work or surfaced insights that would otherwise have stayed hidden.